**Opus 4.8 end-of-life date? And same question for the rest of the Claude family.**

For Claude Opus 4.8, the status is Active (legacy). The model was released on May 28, 2026, and its retirement will come no sooner than May 28, 2027. It remains available, though migrating to Claude Opus 5.6, the current Opus model, is worth considering.

For the whole family, go to the Model deprecations page: https://platform.claude.com/docs/en/about-claude/model-deprecations. It gives the lifecycle status of every Claude model together with the retirement commitment attached to it, so one visit tells you whether a model is still supported and what has been promised about its retirement.